Several plugins can adjust how hard the model works in a tabletop-campaign planner, and one of them is making conversations fail. The developer needs to work out what was altered. The planner uses Claude Sonnet 5.5 with `{"type": "between_tools"}`, that model's way of turning thinking off.

The Claude API error supplies the clue. Its text, `output_config.effort '{level}' differs from the '{current}' in effect before it; effort cannot change when thinking is disabled on this model`, names both values: `{level}` is the newly requested effort and `{current}` is the one that applied earlier. It is a 400 `invalid_request_error`, raised when a per-message effort change picks another level while thinking is off.

Two fixes exist. Take the per-message change out, or move to adaptive thinking by leaving out `thinking` or sending `{"type": "adaptive"}`.